To find out how a file was classified in Microsoft Purview at the moment it was uploaded to claude.ai, choose the Compliance API source that matches what you hold. With the ID of a file in a chat, call Get file metadata. While reading a conversation through Get chat messages, inspect the entries of each message's `files` array. When following upload events, read the Activity Feed activities named `claude_file_uploaded`, `claude_project_file_uploaded`, and `claude_project_document_uploaded`. Those are the three places that can return Microsoft Purview sensitivity labels, a beta feature for Claude Enterprise organizations.